So that a mistaken date range on a portfolio report can be seen instead of slipping by unnoticed, Claude is told to name the report's period in every place the report shows up. It is also told to enter the start and end dates itself ahead of the run, matching the period of the work in hand, and never to forward a range the system filled in by default. These instructions for portfolio systems that run reports without returning structured holdings appear in `partials/rules/report-only-systems.md`, part of the Claude for Financial Advisors plugin from Anthropic.